**Q: If an MCP SDK is Tier 1, it has to support MCP Apps and Tasks, right? That's what "fully supported" means?**

No. None of the three Model Context Protocol (MCP) SDK tiers requires experimental features or protocol extensions, and Tasks and MCP Apps are both named as examples of what falls outside the requirements. The Tier 1 obligation is to implement every non-experimental feature, optional capabilities like sampling and elicitation included. An SDK can therefore hold Tier 1 status without Tasks or MCP Apps, and if your project depends on either one, check that SDK's support for it separately from its tier.